Someone comparing the two ways to cache Claude prompts might hope that the simpler one brings cheaper writes, a lower token minimum, looser ordering of context or a search reaching further back than 20 blocks. None of those differ. Pricing, minimum token thresholds, context ordering requirements and the 20-block lookback window hold equally for explicit breakpoints on content blocks and for automatic caching through a top-level `cache_control` field, because the Messages API runs both on the same caching infrastructure.